**Cause and next step in browser error messages**

A browser error message is the text your executor (the code that runs browser actions) returns when a call from the Claude API's browser use tool, `browser_toolset_20260801`, fails. A useful one states the cause and, where possible, what to do next. These two do that:

```text
Error: Navigation to https://example.com/status timed out after 30 seconds. The page may be unavailable.
Error: ref_3 is stale or not found on the current page. Re-read the page to get fresh references.
```

A bare `Error: navigation failed` gives Claude nothing to act on.